`k12-lesson-plan-creation`, Anthropic's agent skill for building standards-aligned lesson plans, assigns time to five of the six phases of a grades 9–12 science lesson. Launch Phenomenon gets 5–10 minutes, Investigation gets 20–25 minutes, Scientific Argumentation gets 15 minutes, Explanation/Modeling gets 15 minutes and Science-Society Connection gets 5 minutes. The lesson ends with a Formative Check, for which the skill states no time in this grade band.